A newly chartered MCP group with nobody on its roster yet omits the member list from its charter. Once a Model Context Protocol Working Group or Interest Group has members, the charter names them and notes their participation levels where those apply, using tiers and criteria set by the shared governance rules. This roster is the Membership section of the charter template in SEP-2149, a Final process proposal created on 2025-01-15.